**Q: How much of the finished document do the financial and valuation parts take up in the initiating-coverage skill?**

Task 5 (Report Assembly) of the skill, part of the equity-research plugin in Anthropic's financial-services repository, states an expected result for both phases.

Phase C, Financial Analysis, should complete pages 18-30 of the DOCX report. That amounts to about 13 pages, 5-7K words, 7-8 charts and 6-8 tables.

Phase D, Valuation Analysis, should complete pages 31-40. Its expected size is about 10 pages, 3-4K words, 5-6 charts and 4-5 tables.

By these targets the financial section is the larger of the two in pages, words, charts and tables.